Five places deserve a look when you suspect that a model in a Claude eval is being shown its own answer key: the prompt, the few-shot examples, the system message, the tool descriptions and any file readable by the agent. Few-shot examples are a common culprit when someone assembled them by copy-paste from the golden set of expected answers. An exact match is not required, since a near-paraphrase gives the answer away too. The name for this flaw is label leakage.